# Runbook: restoring signed access to Claude Managed Agents on Amazon Bedrock

Use this runbook when a Python script that calls the Claude Managed Agents beta on Amazon Bedrock can't pick up its IAM role's credentials.

**Step 1: confirm the client.** The script should build it this way, which reads the default AWS credential chain:

```python
from anthropic import AnthropicBedrock

client = AnthropicBedrock()
```

The separate Claude in Amazon Bedrock integration (`bedrock-mantle`) uses another client. Neither its bearer tokens nor its model IDs work with Claude Managed Agents.

**Step 2: inspect the environment.** Verify that an IAM role's credentials are in use and that `AWS_REGION` holds a region offering Claude Managed Agents. If `AWS_BEARER_TOKEN_BEDROCK` is set, unset it so that the client signs requests with the AWS credentials.

**Step 3: upgrade the SDK.** Do this with your package manager before trying any workaround. No extra package is needed, since the packages used for Claude in Amazon Bedrock already contain this client.

**Step 4: export the profile's credentials.** Only if upgrading didn't help, run this with AWS CLI version 2, putting your own profile name in place of `my-profile`:

```bash
eval "$(aws configure export-credentials --profile my-profile --format env)"
```

Within that shell, the exported values outrank `AWS_PROFILE`. They also expire. At that point, repeat the command and restart the script.

**Step 5: review the account setup.** AWS's guide to Claude Managed Agents explains how to prepare the AWS account, the IAM roles and the sandbox. It lists the permissions for the role that signs requests and for the role that sessions run as, and it links to the REST API reference for callers that don't use an SDK.